**Q: Once I've retrieved the relevant pieces of a financial report, how do I lay them out in the prompt to Claude?**

One layout for a Retrieval Augmented Generation (RAG) prompt uses two pairs of tags. The user's question goes inside `user_question` tags, and the retrieved chunks, meaning the smaller pieces that the report was split into, go inside `financial_document` tags:

```
<user_question>
What risks does this company face?
</user_question>

<financial_document>
(only the relevant chunks, such as the "Risk Factors" section)
</financial_document>
```

What distinguishes this from sending the whole document is the content of the `financial_document` tags. They hold only the chunks that your search found relevant to this question. If the report was split into six chunks, the irrelevant ones are left out of the prompt.